A drywall subcontractor finds a set of plans attached to an old email from the general contractor. She wants a quote from them but isn't sure they are the latest version.

For drawings and plan sheets, the proposal-builder skill in Anthropic's Small Business plugin tells Claude to read the title block first. The title block is the part of a sheet that carries its identifying details, and the skill names four to check: the revision, the date, the scale, and whether the drawing is issued for construction or preliminary.

This check comes before any quantities are taken. The skill's discovery extraction reference gives the reason in one sentence: "A quote against a superseded revision is a quote against the wrong job." The revision and date on the subcontractor's sheets show which version of the job her price would describe.